**What do people mean by "injection" when they talk about preserved thinking? Not prompt injection, I assume.**

Correct, here it refers to your own harness. Injection means appending something to a user turn for a single request, such as a reminder, a status line or a token count, and then removing or rebuilding it on the next request. Claude API models with preserved thinking, Claude Mythos 5.1 among them, bind each `thinking` block to every message before it, so the turn that loses its reminder has been edited. The `prefix_diff.py` pair diff of consecutive requests shows it like this:

```text
messages[2] (user) content[1] (text) removed: {"text":"<reminder>Answer in one sentenc...
```

The script's `--scan` mode looks for one form in source code, reminder tags stripped with a regex, so read for the others by hand.